The "usable in practice" check in `/claude-api build-eval` applies to production transcripts and logs, the highest-fidelity input source for evaluating a Claude app. The workflow asks where the data lives, such as Datadog, a database, S3 or a logging endpoint, and whether a sample can be pulled. Before pulling anything, it confirms two points: whether a retention policy will force deletion of the data, and whether the data contains PII (personally identifiable information) that cannot sit in a repo.